**Q: How does the analyzer in a Claude eval hill-climb decide which transcripts to look at, and what comes back from it?**

The analyzer, a subagent that proposes each round's change, scans the train-split scores to pick which transcripts to read. Its reading method is up to it. It can sort by the target metric, diff low scorers against high scorers, correlate across metrics, or spot cases that have stayed flat across rounds. What it returns is a proposed change plus a short rationale citing the specific traces that motivate it. Save that rationale to the round's `vN/change.md`.